The address `mcp.makebox.ai` is the endpoint a user will see on the Claude marketplace page for MakeBox's GoHighLevel billing plugin. It is the host that the plugin's included connector links to. That connector is named Makebox Ghl, and it comes as part of Invoices & Payments for GoHighLevel, the plugin for invoices, reminders and payment records in GoHighLevel.